To save money, a consultant designing an agent-driven code upgrade for a client plans to try the cheaper model first and hand over to a stronger one only on failure. Anthropic's article "How to prepare for AI-driven code modernization projects" (September 23, 2026) allows this pattern: the workflow can escalate to a more expensive model when a less expensive one fails to meet the certificate, the agreed conditions for a correct change. It attaches a warning. Teams should analyze retry rates carefully while piloting on a small part of the codebase, "since several cheap attempts can cost more than one expensive one." The authors note that Claude can do much of this cost analysis with the team if it has access to both the workflow and the pilot data.